A bike shop owner writes short, informal job ads with the pay listed first. A friend helping with hiring asks why Claude kept that unusual order when drafting the new mechanic ad, since a more conventional layout was possible.

Claude was following the job-post-builder skill in Anthropic's Small Business plugin, which preserves the format of a document the user already has. The skill gives its reason directly: "Someone who has already settled on a format has usually settled on it for a reason, and a silent rewrite reads as the skill knowing better."

So the skill tells Claude to mirror the owner's section names, ordering, tone and established boilerplate. If its own reference file, the checklist for that kind of document, contains something the ad lacks, Claude asks about the gaps in one question before writing and adds the missing parts only when the owner confirms.